**Q: What format do the paging thresholds take in the On-Call Kit, and what happens to things below them?**

In Anthropic's On-Call Kit, the ONCALL.md template holds them in a four-column table:

```markdown
| Signal | Page when | Sustain | Exempt when |
|---|---|---|---|
| {{e.g. pipeline error rate}} | {{> N%}} | {{M min}} | {{known deploy window; see Deploy windows}} |
```

The `{{...}}` placeholders are values a human on your team sets. The criteria are written in plain English on purpose, so judgment clauses such as "not during a known deploy window" are allowed. Anything observed that does not trip the criteria is logged to `lessons.md` for the morning sitrep (situation report) instead, following rule 3 of the kit's `CLAUDE.md`.